**Performance improvements in Anthropic Ruby SDK 2.18.0**

Anthropic Ruby SDK 2.18.0 (2026-12-07) contained two performance improvements, and both concerned JSON schemas. The first was in schema conversion: the SDK converted model classes and tools to JSON schemas faster. The second was in tracing, which stopped deep-copying the JSON schema of a structured-output request on every call.